# Questions and answers: the process behind a local MCP server in Claude Desktop

**Can I test the Filesystem Server without opening Claude Desktop?**
Yes. The Filesystem Server is a Model Context Protocol (MCP) server that Claude Desktop starts with `npx`, a Node.js tool, and you can issue the same command in a terminal to see whether it reports errors. Replace `username` the way you did in `claude_desktop_config.json`. For macOS and Linux:

```bash
npx -y @modelcontextprotocol/server-filesystem@2.4.1 /Users/username/Desktop /Users/username/Downloads
```

For Windows:

```powershell
npx -y @modelcontextprotocol/server-filesystem@2.4.1 C:\Users\username\Desktop C:\Users\username\Downloads
```

**Why might `npx` go on failing on Windows?**
One possible cause is that npm was never installed globally. The sign of a global install is that `%APPDATA%\npm` exists on the system. When it does not, `npm install -g npm` installs npm globally.

**Where does a server's own output go when Claude Desktop launches it?**
Its stderr output, meaning the standard error stream, is written to a file named `mcp-server-SERVERNAME.log` in Claude Desktop's log folder, with the server's name in place of `SERVERNAME`.

**That file has many lines. Is the server broken?**
Not necessarily. A stdio server may use stderr for all of its logging, so these files can contain messages that are not errors at all.

**The Filesystem Server works now. Where do I find other servers?**
Published servers can be browsed in the MCP Registry, located at https://registry.modelcontextprotocol.io/. Building a custom server for your own workflows and connecting to remote servers for cloud-based tools are two other ways to extend the setup.